Two brothers run separate businesses, a bakery and a print shop, with different accounting software. The printer wonders whether his package is a second-class choice for forecasting cash compared with his brother's. In the cash-flow-snapshot skill of Anthropic's small-business plugin, ledgers are peers. Whichever of MYOB, NetSuite, QuickBooks, Xero or Zoho Books is connected supplies the ledger legs of the forecast. Those legs are accounts receivable (AR, money customers owe) aging with due dates, accounts payable (AP, money owed to suppliers) with due dates, recurring fixed costs, and the cash balance. Peer status does not mean identical coverage. MYOB, for example, provides only AR and AP and holds no cash balance, while Zoho Books has no bill object, so its recurring fixed costs come from the owner or from recurring expenses.